Whether you add a beta header by hand depends on how you call Claude Managed Agents (beta). Going through the SDK or the `ant` CLI takes no extra step, as both attach it automatically. Writing HTTP requests yourself means including this line on each request to a Managed Agents endpoint:

```
anthropic-beta: managed-agents-2026-04-01
```

If a particular feature's own documentation specifies something different for headers, follow that feature's guidance instead of this default.